Two tickets labeled "cut Claude spend" sit in the backlog of a homework-feedback platform. One reuses the grading rubric that repeats in every request. The other makes the model work less hard on each essay. The product manager asks whether both put feedback quality at risk.

Only the second does. The first ticket is prompt caching, which Anthropic classes as a free win on the Claude Platform: spend drops and quality stays untouched. It is recommended for any workload on any model. The second ticket is effort, a tradeoff lever that gives up intelligence in exchange for lower latency and cost within one model.

On the cost-to-intelligence frontier, where one is bought with the other, caching moves a workload toward the frontier and effort moves it along the frontier. The team can ship caching now and test lower effort against sample essays first.